Swagger does more than validate API specifications against organizational governance policies, according to its Claude marketplace listing on claude.com. The listing says that it can automatically standardize and fix non-compliant APIs. It also describes a documentation role, stating that Swagger can create, manage and publish two kinds of material: documentation portals and API definitions.